`@anthropic-ai/sdk` 1.19.0 is the first version of the TypeScript SDK with permission policies on custom tools in Claude Managed Agents. The reference custom tool loop, the client loop that answers an agent's tool calls and handles approvals through the beta sessions API, needs that version or a later one. Install the package with npm and confirm the installed version is at least 1.19.0.

```bash
npm install @anthropic-ai/sdk
```